`CreateWorkspace`, `ListWorkspaces`, `GetWorkspace`, `UpdateWorkspace` and `ArchiveWorkspace` are the IAM actions for workspace routes on Claude Platform on AWS (prefix `aws-external-anthropic`).

| Action | Route |
| --- | --- |
| `CreateWorkspace` | `POST /v1/organizations/workspaces` |
| `ListWorkspaces` | `GET /v1/organizations/workspaces` |
| `GetWorkspace` | `GET /v1/organizations/workspaces/{id}` |
| `UpdateWorkspace` | `POST /v1/organizations/workspaces/{id}` |
| `ArchiveWorkspace` | `POST /v1/organizations/workspaces/{id}/archive` |

CloudTrail classifies the whole group as Management events, its label for control-plane operations.